**Q: Am I right that the AI Lawyer plugin for Claude can write an NDA and also change one of its clauses afterward?**

Yes, both tasks belong to the document-drafting skill in the AI Lawyer plugin. According to the Claude marketplace listing, that skill drafts, revises and exports an agreement with AI Lawyer. It is meant for when the user asks to draft or write an agreement, contract, NDA, lease or similar document, and also for when the user asks to change a clause in a drafted agreement. An NDA is named explicitly among the document types, and changing a clause is named explicitly among the requests. Exporting the agreement is covered by the same skill.